# Fixed cost, variable return: the economics of calling tools from code

Every use of programmatic tool calling on Claude Platform begins with an expense. A code execution container has to start, and Claude has to generate the script that will call the application's tools. This overhead is small and fixed. The return is variable: fewer tool-result tokens and fewer round trips through the model, in amounts that the shape of the workload determines. The feature requires the code execution tool at version `code_execution_20260120` or later.

The return has three origins. First, what a tool sends back to the script stays out of Claude's context and is excluded from input and output token usage; the final code execution result enters the context, and that result and Claude's response are what get counted. Second, filtering, aggregating and similar transformations run as code and use no model tokens. Third, several calls inside one execution carry less overhead than the same calls spread over separate model turns.

This Python script, running in the container, illustrates the first two:

```python
log_text = await fetch_logs({"server_id": "srv-01"})
errors = [line for line in log_text.splitlines() if "ERROR" in line]
print(f"Found {len(errors)} errors")
```

However long `log_text` is, one printed line reaches the model. As a rough scale, ten direct tool calls use about ten times the tokens of making those calls programmatically and returning a summary.

The balance tips the other way when there is little to shrink. Large results that can be filtered, aggregated or summarized first repay the overhead. A couple of calls with short responses may not, particularly on a conversation's first turn, where container and script costs can be greater than the savings.